During code review on a subtitle-translation service, someone proposes deleting the branch that handles malformed replies. The service now sends Claude a schema with each request, so the reviewer argues that the branch can never run.

The branch should stay. The service uses JSON outputs, the structured outputs feature on Claude Platform that makes a response follow the schema sent in `output_config.format`. In rare cases, a response might not match that schema.

Whether the API signals the mismatch depends on the model. On models later than Claude 5.5, a stop reason, the value that reports why a response ended, can indicate when this happens. A service running `claude-opus-5-6` can therefore look at the stop reason before passing the JSON to the next step. If the team runs Claude 5.5 or an earlier model, separate structured outputs guidance applies.